# Workshop plan: an hour from the terminal to Rust with Claude Opus 5.6

**Minutes 0 to 15: the CLI.** Attendees install `ant`, the Claude Platform command-line tool, and send one message.

```bash
curl -fsSL https://platform.claude.com/install/ant.sh | sh
ant messages create --model claude-opus-5-6 --max-tokens 1024 \
  --message '{role: user, content: "Hello, Claude"}'
```

**Minutes 15 to 30: the HTTP request.** The same greeting goes to the Messages API with no SDK. Ask the room to find three headers and to explain where the bearer token comes from: `ant` prints it. Point out that the CLI's `--max-tokens` is written `max_tokens` in JSON.

```bash
curl https://api.anthropic.com/v1/messages \
  -H "Authorization: Bearer $(ant auth print-credentials --access-token)" \
  -H "anthropic-version: 2026-10-21" \
  -H "content-type: application/json" \
  -d '{"model": "claude-opus-5-6", "max_tokens": 1024, "messages": [{"role": "user", "content": "Hello, Claude"}]}'
```

**Minutes 30 to 50: Rust.** Anthropic's Rust SDK is a beta. Attendees import `Client` from `anthropic`, import `MessageCreateParams`, `MessageParam` and `Model` from `anthropic::types::messages`, and type this body into an async `main`:

```rust
let client = Client::from_env()?;
let params = MessageCreateParams::builder()
    .model(Model::ClaudeOpus5_6)
    .max_tokens(1024)
    .messages([MessageParam::user("Hello, Claude")])
    .build();
let message = client.messages().create(params).await?;
println!("{}", message.text());
```

The first line creates the client, the builder describes the request, `create` sends it, and `text()` reads the answer.

**Minutes 50 to 60: what else exists.** Introduce vision, through which Claude reads and analyzes images sent to it. Then name other features and tools for attendees to explore: thinking, web search, file handling, streaming, computer use, fast mode and prompt caching.